**Briefing: the OnlyFonts plugin**

OnlyFonts is a plugin listed in the Claude marketplace, the part of claude.com that presents plugins. Its listing is at https://claude.com/marketplace/plugins/onlyfonts, and it describes the plugin in one line: "Free, openly licensed fonts and the CSS to use them."

That description names two things that the plugin offers. The first is the fonts, which the listing calls both free and openly licensed. Those words cover separate properties: "free" concerns cost, while "openly licensed" concerns the terms under which a font may be used. The second is CSS, short for Cascading Style Sheets, the language that controls how a web page looks, including the typeface in which its text appears. In the listing's wording, the CSS is there so that the fonts can be used.

Two labels accompany the description. The maker of OnlyFonts is given as "system operator", written in lowercase in the line "Made by system operator". The plugin also carries the mark "Anthropic verified". These labels refer to different parties: system operator is credited with making the plugin, and Anthropic is the company named in the verification mark.